Claude Code usage at Epic, the company behind MyChart, came mostly from people who are not developers: Anthropic's customer Q&A with Epic put the non-developer share at over half. Asked what surprised him about this, Epic's SVP of R&D Seth Hain said, "The folks on the ground have the best ideas," and argued that they need the opportunity to explore openly how AI works. He counted non-developers applying tools like Claude Code to their own workflows among the most exciting things he had seen.